An outbound proxy at Priyanka's company strips any HTTP header that is not on an approved list. As the administrator of that proxy, she needs to know which Anthropic-specific headers the engineers may send when they fetch eligibility list files.

The Claude API's Download Eligibility List endpoint (`GET /v1/user_profiles/eligibility_lists/{eligibility_list_id}/content`) accepts three of them. The first, `anthropic-beta`, must contain `platform-efs-attestation-2026-11-05` because the endpoint is in beta. The other two, `anthropic-version` and `anthropic-workspace-id`, are optional strings.

Priyanka should let all three through, along with the headers used for authentication. A typical request sends `anthropic-version: 2026-10-21`, and the example request for Claude Platform on AWS also sends `anthropic-workspace-id: $ANTHROPIC_AWS_WORKSPACE_ID`. The endpoint itself is open only to platforms that Anthropic has approved for this.